`ZOOMSDK::IMeetingShareCtrlEvent` is the interface in the Zoom Meeting SDK for Windows that an app derives from to build a share controller event listener. Such a listener tells the app when screen sharing starts or stops. The header to include is `meeting_service_components/meeting_sharing_interface.h`. The partner-built Zoom plugin in Anthropic's knowledge-work-plugins repository implements one in its share capture example:

```cpp
#include <meeting_service_components/meeting_sharing_interface.h>

class MeetingShareCtrlEventListener : public ZOOMSDK::IMeetingShareCtrlEvent {
    // overrides such as onSharingStatus
};
```